**Q: Fixing our repo-synced Claude plugin will take a day. Can I switch it off until then, including for people who already installed it?**

Yes. In **Organization settings** (Team or Enterprise), open the plugin's row menu, select **Default access**, and choose **Not available**. Members stop seeing the plugin and Claude stops loading it for them, even if they had it installed. Check these cases too:

* If its folder is inside another plugin's folder, set that outer plugin to **Not available**.
* On Enterprise, a group's own **Group access…** setting replaces the organization-wide one for its members, so set any such group to **Not available**.
* A plugin an admin added in Claude Tag can still load when Claude works in a Slack channel.

Set the availability back once the fix has synced.